Revenue by product, revenue by geography, DCF sensitivity and a valuation football field are the four visuals that an initiation report cannot go without under the initiating-coverage skill from the anthropics/financial-services repository. The product view is a stacked area (`chart_03`), the geographic view a stacked bar (`chart_04`), the discounted cash flow sensitivity a heatmap (`chart_28`), and the football field is `chart_32`. Their presence is confirmed twice: once before leaving chart generation and once more before report assembly begins.